**I'm new to the privacy-legal plugin, and a colleague said the options at the end of a generated PIA are a fixed menu of five that never changes. Is that right?**

Your colleague has the number right, but the menu is not fixed. In Anthropic's claude-for-legal repository, the privacy-legal plugin's pia-generation skill ends a Privacy Impact Assessment (PIA) with a next-steps decision tree, a set of options for what to do next. That tree has five default branches: draft the X, escalate, get more facts, watch and wait, and something else. The skill calls these five "a starting point, not a lock-in," and it tells Claude to customize the options to what the skill just produced. The branches offered should therefore reflect the particular assessment that was written, with the defaults serving as the base to adapt.